**The redacted thinking block and its ordinary counterpart**

Redacted thinking blocks can appear in a Claude API response in addition to ordinary thinking blocks, which hold content from Claude's thinking feature. Claude Platform defines four aspects of this family of blocks: their summaries, their signatures, the way they stream and the way an application sends them back. Response-handling code should expect the redacted kind as well as the ordinary kind, and should not treat the ordinary thinking block as the only thinking-related block that can arrive.